An IT administrator who wants to switch off usage events or error reports from the Claude add-in in Office may look for a toggle and find none. Blocking the Sentry host named in the network allowlist is possible, yet crash reports addressed to Anthropic still go out after that block. The missing toggle is how Claude for M365 works in third-party platform deployments, whether or not the organization manages them from the Enterprise Admin Console.